**Reading a child organization's plugin marketplaces**

A parent organization on Claude Enterprise can list the plugin marketplaces of one of its children through the Claude API, if it holds a key with `read:org_audit` or `read:compliance_org_data` that was created for all linked organizations. The child is identified by UUID or by an ID beginning with `org_`, passed in the `organization_id` query parameter of List Plugin Marketplaces (`GET /v1/organizations/plugin_marketplaces`). Expect a 400 for a value in neither form, and a 404 for an organization outside that parent's children or without Plugins API availability.